Kristy Crabtree, global lead of technology for programs at the International Rescue Committee (IRC), said that building and customizing an HTML dashboard the traditional way "would have required engineers involved in the process." In her words, "It would have been costly, and given the number of facilities that would need unique visualizations, we just wouldn't have gone down that road." Claude let the IRC team prototype and adapt its health data dashboard directly.